**Competitor detail after a market sizing in Claude Cowork?**

*The landscape overview is too thin. Need more on the main players.*

Ask for competitor profiles in a follow-up prompt. Claude, working in the Cowork workspace, can research the competitive landscape in detail and assemble profiles of the key players, with their recent moves, positioning and market share estimates. A prompt like this sets the number of companies and the contents:

```
Create detailed competitor profiles for the top 5 players. Include recent product launches, funding, reported revenue if available, and positioning.
```

Note the words "if available": the prompt requests reported revenue only where such a figure can be found. If you want market share estimates in each profile, add them to the list.